On call one night, an operations engineer named Ruth sees her Model Context Protocol (MCP) authorization server making bursts of outgoing requests triggered by visitors who never signed in. The same week, a user reported a failed connection, and no log explained it.

Her server supports OAuth Client ID Metadata Documents, so it fetches a JSON file from the HTTPS URL a client gives as its `client_id`. SEP-991, the MCP proposal created 2025-07-07, lists best practices that address both symptoms:

- Fetch client metadata only after authenticating the user.
- Implement rate limiting on outbound metadata fetches.
- Log metadata fetch failures for monitoring.

Ruth moves the fetch to a point after user login, so anonymous visitors no longer trigger it. She adds a limit on outgoing fetches and records every failed one, which gives her something to inspect at the next connection complaint.